Some instructions for Claude Code should follow you everywhere, some belong to one repository, and some matter only inside a single folder. Claude Code supports all three scopes by looking in multiple locations and merging the contents, broadest first and most specific last. Machine-wide rules go in `~/.claude/CLAUDE.md`, project rules in `<repo-root>/CLAUDE.md`, and folder rules in `<subdir>/CLAUDE.md`, which is loaded only once Claude reads files in that folder. Each one is a markdown context file with the same name, `CLAUDE.md`.